Sprint planning at a coworking-space company includes a ticket estimated at three days: "When a member leaves, retire each connected service in turn, track partial progress, and resume after crashes." Members link a varying number of services to the booking agent, so the estimate seemed fair.

The ticket shrinks to one request. The agent is built on Claude Managed Agents (beta), where a member's logins are credentials inside a vault. Archiving the vault cascades to all of its credentials:

```
POST /v1/vaults/{id}/archive
```

Every secret is purged, and the records are retained for auditing, so no per-credential loop is needed. A team subscribed to webhooks receives `vault.archived` plus a `vault_credential.archived` event for each underlying credential. One consequence goes into the revised ticket: sessions that are already running continue, but any future session that references this vault fails.